Someone browsing the Claude marketplace for emotional health or sleep support can look for the category label "Emotional health & sleep." One listing filed under that label can be added to Claude through its "Add to Claude" link and covers meditation, sleep tracks, breathwork, music, and spiritual talks. That listing is Insight Timer.